**Refresh tokens for customers who already linked**

Customers who linked to your app through Linked billing (beta) before it could request refresh tokens have to go through approval a second time before you get one. Send each of them through the same approval as when they first linked, using their existing user profile and leaving the link in place. To avoid this extra round, an app that will need refresh tokens should have **Offline access** enabled on its **Permissions** tab in the Claude Console ahead of the first customer link.